`if err := stream.Err(); err != nil { log.Fatal(err) }` is the statement placed right after a `for stream.Next()` loop in the Claude API Go SDK. It checks the stream from `client.Messages.NewStreaming` for an error once iteration is over. The loop's purpose makes no difference: the check follows a loop that prints text deltas and equally follows one that accumulates the final message.

```go
for stream.Next() {
    // print text deltas, or call message.Accumulate(stream.Current()) and check its error
}
if err := stream.Err(); err != nil { log.Fatal(err) }
```